A developer on Windows finds that her build script suddenly can't see the variables she saved in the app's settings, and she is about to re-enter all of them.

Both the cause and the first fix concern secure storage, the operating system facility (DPAPI on Windows, Keychain on macOS, GNOME Keyring or KWallet on Linux) that Claude Desktop on third-party (3P) uses for encryption. While secure storage isn't available, Code sessions don't get the environment variables that the user saved in the app's settings. The exception is `CLAUDE_CONFIG_DIR` in Claude Desktop 20.24353.0 or later. On a Mac or on Windows, the built-in browser also keeps cookies and other website data only in memory during that time. Restarting the app can bring secure storage back, so she should try a restart before anything else.